Yesterday's troubleshooting is finished, but each time Ottoline types `claude` in the same PowerShell window, her skills and preferences are missing. Earlier, from an empty directory, she had started Claude Code with a clean configuration:

```powershell
$env:CLAUDE_CONFIG_DIR = "$HOME/claude-clean/config"
claude --setting-sources user
```

Those commands are correct: `CLAUDE_CONFIG_DIR` swaps in a fresh directory for `~/.claude`, and `--setting-sources user` turns off project configuration. The catch is how long the variable lives. In PowerShell it remains set for the rest of that PowerShell session, so every later `claude` launch in the window keeps reading the clean directory. The Bash and Zsh form differs, since it applies to one launch.

To return to her usual directory, Ottoline clears the variable before launching again:

```powershell
Remove-Item Env:CLAUDE_CONFIG_DIR
```